A due-diligence tool for small acquisitions has separate agents for contracts, finances and news coverage. Hand-written glue code passes text between them, and approval prompts for tool use get lost in the shuffle.

Claude Managed Agents (beta) coordinates multiple agents, subagents or threads through the `multiagent` setting on the agent:

```
multiagent: {type: "multiagent_20261001", subagents: {...}, workflows: {type: "enabled"}}
```

The `{...}` stands for the subagent configuration. The `workflows` part lets the agent run many agents in phases as a background workflow run, and it is paired with a system-prompt line that says when to start a run.

Two mechanisms come with such setups. Session threads are one, and cross-posted tool confirmations are the other, so the client should be ready to handle those confirmations.